**Empty arrays for the HTTP hook keys in Agent SDK `managedSettings`: honored or ignored?**

Honored, unless the administrator defines `hooks` or enables a plugin. With `allowedHttpHookUrls: []`, Claude Code runs no HTTP hook except for URLs that another settings source lists. With `httpHookAllowedEnvVars: []`, HTTP hook headers can include only the environment variables that another settings source lists. The same keys with entries are ignored in `managedSettings` and belong in the SDK `settings` option.

You need Claude Code v2.1.309 or later, or TypeScript Agent SDK v0.3.309 or later. These are parent settings, passed by the host application, so where an administrator deploys managed settings Claude Code can ignore them unless that administrator lets an embedding host add policy.